Off-task content can show up on either side of an exchange with Claude: in the message an end customer submits, or in the answer that comes back. A product that wants to remain non-promptable puts a lightweight model in place to inspect both and declines whatever falls outside its task. This practice, screening requests and replies, belongs to the guardrails that keep an offering's limits working.